There is one Claude Platform product in which reasoning before an answer can be neither enabled nor disabled by the developer. It is always on, whichever Claude model the agent uses. The platform picks the configuration, so the `thinking` field familiar from Messages API requests does not exist in an agent's definition. A developer who wants more or less reasoning adjusts effort on the agent's model, which governs token spending. The product that behaves this way is Managed Agents.